Someone holding an existing list of contacts may have only partial details, such as LinkedIn URLs, email addresses, NPI numbers, or names paired with employers. Any of these four inputs can be the starting point for enriching the list from within a Claude conversation. The Claude marketplace connector that performs this enrichment is RocketReach.